`events.WithRawResponse.StreamStreaming(session.ID)`, where `events` is `client.Beta.Sessions.Events`, is the first of three steps that start a Claude Managed Agents (beta) turn in C#. Awaiting it opens the session's event stream. The user message is sent next, and `stream.Enumerate()` is read last. A stream delivers only events that occur after it opens, which is why it comes first.

```csharp
var events = client.Beta.Sessions.Events;
Task Send(BetaManagedAgentsEventParams e) => events.Send(session.ID, new() { Events = [e] });

using var stream = await events.WithRawResponse.StreamStreaming(session.ID);
await Send(new BetaManagedAgentsUserMessageEventParams
{
    Content = [new BetaManagedAgentsTextBlock { Text = "Write a script that prints the first 20 primes" }],
});
await foreach (var e in stream.Enumerate()) { /* handle e.Value */ }
```